**Lab exercise: predict the output before you run it**

Preserved thinking on the Claude API ties each thinking block to the content before it, and the prefix check detects changes to that content. Read this program, written with the Anthropic Python SDK's beta Messages method, and answer the questions.

```python
import anthropic

client = anthropic.Anthropic()
user_turns = [
    "How many positive integers below 500 have exactly 6 positive divisors?",
    "How many have exactly 8?",
    "How many have exactly 10?",
]
messages = []
for turn, user_turn in enumerate(user_turns, start=1):
    messages.append({"role": "user", "content": user_turn})
    response = client.beta.messages.create(
        model="claude-opus-5-6",
        max_tokens=16000,
        thinking={
            "type": "adaptive",
            "block_binding": {"prefix_mismatch_behavior": "drop_block"},
        },
        system="Answer briefly." if turn == len(user_turns) else anthropic.omit,
        messages=messages,
        betas=["thinking-binding-controls-2026-08-01"],
    )
    messages.append({"role": "assistant", "content": response.content})
    entries = response.input_transformations or []
    for entry in entries:
        if entry.type == "thinking_dropped":
            print(entry.type, entry.path, entry.reason)
```

1. Which request prints something, and what?
2. Why are the paths odd-numbered?
3. Why number theory and not small talk?
4. What changes with `"error"` in place of `"drop_block"`?

**Answers**

1. Only the third. The first two omit `system`, and the third adds it ahead of all earlier thinking:

```text
thinking_dropped messages.1.content.0 prefix_binding_mismatch
thinking_dropped messages.3.content.0 prefix_binding_mismatch
```

2. A `path` always gives the block's place in the request as sent, and here the assistant messages occupy indexes 1 and 3. The position quoted in the 400 error carries no such guarantee.

3. Under adaptive thinking, `claude-opus-5-6` can skip thinking on an easy prompt, which leaves nothing to check. Even hard prompts may produce a turn without thinking, so one line fewer is a legitimate result. A real test confirms that the first response contains a `thinking` block.

4. The third request fails with the 400 error saying "The block is bound to a different conversation", so no entries are printed.